**Q: A business team wants to start a new project with a supplier we already use. How can I see what we've signed with them using Anthropic's Legal Productivity Plugin?**

Run `/vendor-check` with the vendor's name. The command checks the status of existing agreements with that vendor across your connected systems:

```
/vendor-check Acme Corp
```

Its report covers existing NDAs (non-disclosure agreements), MSAs (master services agreements), DPAs (data processing agreements), expiration dates and key terms. A new engagement with an existing vendor is the case the plugin's example workflow uses: you view the agreements, dates and terms at a glance and learn whether a new NDA is needed or the work can proceed under existing terms. The general form is `/vendor-check [vendor name]`.